**Q: Need one token's historical USD price from TRES Finance. Which query, and what comes back?**

Use `getStatelessPricing`, which the tres-cost-basis skill in the TRES Finance plugin for Claude Code uses to price a single asset at a specific time. It takes `platform` (for example "ETHEREUM"), `assetIdentifier` (such as a contract address), `currencies` and an optional `timestamp`, and returns `prices`, `assetClassId` and `symbol`.

```graphql
query GetStatelessPricing(
  $platform: Platform!,
  $assetIdentifier: String!,
  $currencies: [Currency]!,
  $timestamp: DateTime
) {
  getStatelessPricing(
    platform: $platform,
    assetIdentifier: $assetIdentifier,
    currencies: $currencies,
    timestamp: $timestamp
  ) {
    prices
    assetClassId
    symbol
  }
}
```

```json
{
  "platform": "ETHEREUM",
  "assetIdentifier": "0x...contractAddress",
  "currencies": ["USD"],
  "timestamp": "2020-11-24T09:01:26Z"
}
```

The `prices` field is a JSON object keyed by lowercase currency, like `{"usd": 0.015}`.